**How does the triage agent know what the finder reported?**

*I'm following the Claude Cookbook vulnerability detection agent. If triage is a new call, how does it see the earlier results?*

Through its prompt. In that Python Claude Agent SDK tutorial (published April 22, 2026), triage is a fresh `query()` call, and an f-string pastes in both the threat model and the find agent's text output:

```python
TRIAGE_PROMPT = f"""\
Triage these findings against the source in this directory and the threat model
below. For each: verify it is real (cite the line), derive severity from
reachability across the trust boundaries in the threat model, and collapse
duplicates by root cause.

## Threat model
{threat_model}
## Raw findings
{findings_text}
"""
```

With both blocks present, the triage agent can check each claimed bug against the actual code and judge its severity from the threat model's trust boundaries.